**Briefing: the monday CRM plugin for Claude**

monday CRM is a plugin listed in the Claude marketplace on claude.com, at `https://claude.com/marketplace/plugins/monday-crm`. The listing states its purpose in one line: "Run your monday CRM in plain language." CRM stands for customer relationship management, and the plugin's users work on the pipeline and deals in their monday CRM by describing what they want in ordinary words.

**What it is built on.** The plugin rests on the official monday MCP connector. MCP is short for Model Context Protocol.

**What it can produce.** Three of the tasks in the listing concern setting up and viewing a sales pipeline, meaning the set of deals in progress:

- Building a pipeline from scratch.
- Starting the day with a briefing in which deals are ranked.
- Spinning up a dashboard for forecasts.

**Where the results go.** The listing calls the plugin's capabilities skills and makes one claim that covers all of them: "Every skill writes back into monday as a real update, doc, or dashboard." By that description, the output of a skill ends up inside monday in one of those three forms, whichever skill the user ran.